At a university research lab, Hannah maintains a tool that removes graduating students from project workspaces at the end of each term. Until now the tool has printed "done" after every request, and she wants its log to say who left which workspace.

The reply from the Claude API already contains that information. Delete Workspace Member, the beta organization endpoint reached at `DELETE /v1/organizations/workspaces/{workspace_id}/members/{user_id}`, returns an object with three fields when it succeeds. The `type` field gives the deleted object type, `"workspace_member_deleted"`. The `user_id` field is a string, and `workspace_id` is a string as well.

Hannah changes her tool to parse the JSON reply and write `user_id` and `workspace_id` into each log line, with `type` beside them. Those three fields make up the documented return object, so her parser is built around them alone.